`BetaSpendLimitAutoRaiseRevertsTo`, in the Claude API's beta Spend Limits API, says what happens when an automatic raise on a member's per-user spend limit is reverted. It takes one of two forms. `BetaSpendLimitAutoRaiseRevertsToAmount` means that the member's earlier per-user amount is restored. `BetaSpendLimitAutoRaiseRevertsToInherited` means that the limit is removed, so an inherited limit applies again.

```
BetaSpendLimitAutoRaiseRevertsTo =
  BetaSpendLimitAutoRaiseRevertsToAmount
  or BetaSpendLimitAutoRaiseRevertsToInherited
```